Redesigned Claude projects, in beta on Team and Enterprise plans, have two coding examples in Anthropic's November 30, 2026 announcement. Asked to bring every service up to a new lint config, Claude runs one thread per repository, and each thread has its own pull request. Asked to move an app off a deprecated library, Claude divides the migration into threads that follow the project's instructions, while new bugs go into the same conversation.